**Design note: a TypeScript travel assistant and the meaning of "async"**

Our assistant calls Claude through Anthropic's TypeScript SDK and uses the tool runner, a beta helper that executes tools when Claude calls them and manages the conversation. The interface displays only the finished reply, so the code skips iteration and awaits the runner object itself, which produces the final message:

```typescript
const client = new Anthropic();
// getWeatherTool and calculateSumTool are defined with the SDK's tool helpers
const runner = client.beta.messages.toolRunner({
  model: "claude-opus-5-6",
  max_tokens: 1024,
  tools: [getWeatherTool, calculateSumTool],
  messages: [
    { role: "user", content: "What's the weather like in Paris? Also, what's 15 + 27?" }
  ]
});

const finalMessage = await runner;
```

During planning, someone proposed that a slow weather lookup could overlap with Claude's other work because the lookup function is declared async. That proposal mixes two separate ideas. Async tools are a feature of the Messages API that lets Claude continue working while a slow tool is still running. Declaring a tool function as async in application code has no connection to that feature.

The tool runner does not support async tools. Under the runner, Claude waits for the result of each tool, however the function was declared.

**Decision.** We keep the tool runner for this release and accept that Claude pauses for each lookup. If overlapping work becomes a requirement, the team will replace the runner with an agentic loop that we write ourselves, because that is the only way to use async tools.